`FDA-Clinical-Protocol-Template.md`, an asset of the clinical-trial-protocol skill in Anthropic's anthropics/healthcare repository, describes itself as a suggested format for Phase 2 and 3 clinical trials. It targets trials funded by the National Institutes of Health (NIH) and conducted under a Food and Drug Administration (FDA) Investigational New Drug (IND) or Investigational Device Exemption (IDE) application. Investigators for such trials are encouraged to use it, and the template notes that others developing phase 2 and 3 IND/IDE trials may also find it useful.